**Can I pull all of last month's GoHighLevel texts and emails into something I can review, using the MakeBox plugin for Claude?**

The `export-messages` skill in Conversations & SMS for GoHighLevel is built for this. It reads all GoHighLevel messages of a chosen period, such as a month, and turns them into three things for review: a table, numbers and topics. Its description says to use it when someone asks to export or download messages, SMS or emails, and it also covers questions about how many texts were sent. The skill works across a period of messages, whereas the plugin's `summarize-conversation` skill deals with a single customer conversation.